**Is there a Claude plugin that will build a matching color palette if I only have one color to start from?**

Yes. Color Palette Generator, a plugin made by Pagespool and listed in the claude.com marketplace, does this. It gives you up to eight colors that fit together. The starting point can be a single color that you already have, or it can be an idea with no specific color attached. Eight is the upper limit, so a palette from this plugin may hold fewer colors than that. The marketplace page has an "Add to Claude" link for adding the plugin.